**I counted five "list" tools for the Cube integration with Claude. Is that all of them, and which are they?**

Your count is correct for what the Cube Software listing in the Claude marketplace shows. The Cube MCP server, which links Claude to the Cube financial planning and analysis platform, has five tools there whose names begin with `list_`: `list_companies`, `list_connections`, `list_dashboards`, `list_planning_tables` and `list_tags`. Three of them share a subject with a creation tool on the same server, namely `create_dashboard`, `create_planning_table` and `create_tag`. Companies are among the parts of a Cube financial model that the listing says Claude can explore.